**Q: My MCP server only needs to run locally as a subprocess. I can start it without setting up an Express app, can't I?**

Correct. Use stdio, the transport for local integrations such as command-line tools, local development and subprocess integration. The Node/TypeScript guide in the mcp-builder skill of Anthropic's anthropics/skills repository starts a stdio server in three lines: import `StdioServerTransport` from `@modelcontextprotocol/sdk/server/stdio.js`, create an instance, and await `server.connect(transport)`, where `server` is your `McpServer`.

```typescript
import { StdioServerTransport } from "@modelcontextprotocol/sdk/server/stdio.js";

const transport = new StdioServerTransport();
await server.connect(transport);
```

That import path belongs to v1 of the TypeScript SDK. The guide is only for projects already on v1 and sends new servers to the v2 guide.